**Our Enterprise org has HIPAA enabled. Is Claude in Chrome banned for us, and if we switch it on, does our BAA cover it?**

It's not banned, but it starts disabled. For Enterprise organizations with HIPAA enabled, Claude in Chrome (the browser extension that Claude Code uses for browser automation) is off by default. An Owner can enable it under **Organization settings > Claude in Chrome**.

On coverage, be careful: your Business Associate Agreement (BAA) with Anthropic doesn't cover data sent to third-party sites through Claude in Chrome. Anthropic's HIPAA Implementation Guide lists the Eligible Services.

One separate condition overrides the Owner's choice. If your organization also has Zero Data Retention enabled for Claude Code, Claude in Chrome remains unavailable inside Claude Code.